**Models tab of the role editor (Claude Enterprise)**

The Models tab of the custom role editor on Claude Enterprise plans sets which Claude models a role can use and the maximum effort level members can select on each one. The role's default model and default effort level are set on the same tab. The organization-level model setting is the ceiling, so a role can't grant a model that's disabled for the organization. Custom roles affect only members whose role is "Custom."